**Which settings work on every kind of Claude Code hook?**

*I keep seeing different keys in hook examples. Is there a base set that works no matter what the hook does?*

Yes. A hook handler, meaning one object in the inner `hooks` array of a Claude Code hook configuration, accepts five common fields:

- `type` is the only required one: `"command"`, `"http"`, `"mcp_tool"`, `"prompt"`, or `"agent"` (agent hooks are experimental and may change).
- `if` filters when the hook runs, and only certain events evaluate it.
- `timeout` is the number of seconds before the hook is canceled.
- `statusMessage` replaces the spinner text while the hook runs.
- `once` allows removal after a successful run and is honored only in skill frontmatter.

Each type then adds fields of its own, such as `command`:

```json
{
  "type": "command",
  "command": "/path/to/lint-check.sh",
  "timeout": 30,
  "statusMessage": "Linting"
}
```